**I copied the bash handler from Anthropic's orchestration mode example. The model does `cd` in one call, and the next call is back where it began. Is the tool broken?**

That comes from the handler, not the tool. The contract for the Claude API's `bash_20250124` tool describes a persistent session, but the example, which runs commands locally, starts a fresh subshell for every call to keep the code easy to follow. A directory change or an exported variable therefore doesn't carry over to the next call. For a production agent, put a long-lived shell behind the tool. With one in place, the working directory, the environment and the `restart` action all behave the way the tool's contract specifies.